**Q: We sit behind a Claude apps gateway. I read that with Claude Code 2.1.352 we have to pin models ourselves if we want to keep an older Opus or Sonnet. Did I get that right?**

You did. Claude Code 2.1.352 updated the Claude apps gateway defaults. To stay on an older Opus, set `ANTHROPIC_DEFAULT_OPUS_MODEL`, and to stay on an older Sonnet, set `ANTHROPIC_DEFAULT_SONNET_MODEL`.

The same release also makes it easier to see what is available before you choose. Behind a Claude apps gateway, the `/model` command now shows the Opus, Sonnet and Haiku versions that the gateway offers.